**Q: Keyboard only. How do I operate the buttons and fields in a Claude Code mod's pane?**

First give the pane or band keyboard focus, for example with Ctrl+X then Tab. From there, Tab moves to the next control. Enter acts on whichever control is focused: it presses a `Button`, submits an `Input` (a text field), or picks in a `Select` (a list of choices).

A button with a hotkey can also be pressed with that single key. The exception is when an `Input` has the focus: every printable key then goes into the field, so a hotkey letter is typed as text and the button isn't pressed. Tab away from the field first. In the VS Code extension, buttons have no hotkeys at all.